**Q: Does Claude for M365 break if we block `o1158394.ingest.us.sentry.io`?**

No. That domain is optional for the Claude Office add-ins. It handles crash and error reporting, and the only effect of blocking it is degraded diagnostics. The answer is the same in both network configurations: the Anthropic API one (1P), where users sign in with Claude accounts and inference goes to `api.anthropic.com`, and the third-party one (3P), where users sign in with Microsoft Entra ID and inference goes to an LLM gateway, Amazon Bedrock, Vertex AI, or Microsoft Foundry.